Tenants report leaky taps through an apartment-maintenance chat, where each conversation lives on a message thread. An answer from `claude-sonnet-5-6` ends partway with no usable token, and the developer is unsure whether the recovery request can go out on the existing thread.

For an app using the Resumable Messages beta (header `resumption-2026-10-08`), it depends on what the recovery changes. If the request only adds a `user` message, a new create request isn't required. Any other recovery, such as starting again without the turn's blocks, means sending the full conversation in a new create request.

The exception has its own fallback. Should the request that only adds a `user` message come back with `thread_not_found`, the app switches to a new create request containing the full conversation. The maintenance chat therefore needs the whole conversation on hand for both cases.